**Streamable HTTP, OAuth and resource mentions for MCP in Claude Code**

Streamable HTTP MCP servers became supported in Claude Code 1.0.27, released June 18, 2025. MCP is the open standard through which Claude Code connects to servers that provide tools and resources. The same version let remote MCP servers use OAuth, whether they connected over SSE or HTTP, and it allowed MCP resources to be @-mentioned. MCP OAuth Authorization Server discovery followed in version 1.0.35 on June 25, 2025.